A tutoring site for statistics students wants Claude to actually run the scripts it writes, so that worked answers come from real output. The lone developer has been considering launching those scripts as subprocesses on the web server, and is uneasy about running generated commands next to the production app.

The code execution tool on Claude Platform removes that step. It runs Python and Bash code inside a sandboxed container, an isolated environment for executing code. A Python calculation and a Bash command are both within its scope.

Code execution is one of the server tools, which Anthropic runs. The Claude API performs the call internally, and the developer sees the call and its result in the response without handling execution. If the same request also includes the `_20260209` or later versions of web search or web fetch, use `code_execution_20260120` or later, because the API rejects older code execution versions alongside them.